A hobbyist game developer named Tomás has a small project with no environment variables and no tests yet. He wonders whether his guide for Claude must still cover every topic that a large team's guide would.

It does not need to. The templates reference of the claude-md-improver skill, part of Anthropic's claude-md-management plugin in the claude-plugins-official repository, recommends eight possible sections for a CLAUDE.md file, the project memory file that helps Claude understand a project. They are Commands, Architecture, Key Files, Code Style, Environment, Testing, Gotchas and Workflow.

The reference states: "Use only the sections relevant to the project. Not all sections are needed." Tomás can therefore treat the eight as a menu. He writes Commands, Architecture and Gotchas, which his game has material for, and leaves out Environment and Testing because he has nothing to put in them.